Which features are covered, and what must a customer have in place, when protected health information is handled with Claude in Microsoft Foundry? Both questions concern HIPAA readiness, the Anthropic arrangement that Foundry customers can use for such data. The answers are published at https://trust.anthropic.com/resources, in a document called the HIPAA Implementation Guide.